`source` is the filter parameter of the List Skills call in the Claude API. It narrows the returned Agent Skills by skill type. A workspace can see both Anthropic pre-built Skills and its own custom Skills, and passing `"custom"` keeps only the latter. In the Python SDK:

```python
client = anthropic.Anthropic()
custom_skills = client.skills.list(source="custom")
```

Every Skill in a listing also states its type in `skill.source.type`. List Skills supports pagination too.